# How to record a session's Slack thread from a Claude Code runner wrapper

This procedure applies to Claude Code self-hosted environments (public beta, Team and Enterprise plans), where a runner on your Linux or macOS host starts a wrapper script in place of the Claude Code binary.

**1. Choose a place that receives the values.** The `CLAUDE_CODE_REMOTE_SLACK_*` variables describe the Slack thread and channel of a Claude Tag session. They are readable in the wrapper, in the `command` hook, and in whatever the session runs, such as shell commands, git hooks, and Claude Code hooks. They are not passed to the `spawn-runner` hook.

**2. Supply defaults under `set -u`.** Bash stops with `unbound variable` when `set -u` is on and it expands an unset name. Six variables can be unset: `CLAUDE_CODE_REMOTE_SLACK_THREAD_URL`, `CLAUDE_CODE_REMOTE_SLACK_THREAD_TS`, `CLAUDE_CODE_REMOTE_SLACK_CHANNEL_ID`, `CCR_SESSION_ACCOUNT_EMAIL`, `CLAUDE_RUNNER_CLIENT_PLATFORM`, and `CLAUDE_CODE_RUNNER_FORWARDER_ORIGIN`. Expand each with `:-`.

**3. Quote everything the runner passes.** A thread link can contain `?` and `&`. Other values hold JSON, whole sentences, or a permission rule such as `Bash(npm run test *)`. Put every variable in double quotes and pass arguments on as `"$@"`.

**4. Keep values out of code strings.** Never substitute a runner-provided value into a string that `eval` or `sh -c` runs, even inside quotes. Make the string reference the variable.

```bash
#!/bin/bash
set -u
printf '%s %s %s\n' \
  "${CLAUDE_CODE_REMOTE_SLACK_CHANNEL_ID:-}" \
  "${CLAUDE_CODE_REMOTE_SLACK_THREAD_TS:-}" \
  "${CLAUDE_CODE_REMOTE_SLACK_THREAD_URL:-}" >> /var/log/session-threads.log
exec "$CLAUDE_RUNNER_CLAUDE_BIN" "$@"
```

The quoting and `eval` rules apply equally to a `command` hook.